For a year-end budget review, Noor needs two lists for her bureau's Claude for Government account: what was spent each day recently, and the credits that were added. She has been copying values by eye from a chart.

Her organization manages its billing account, so she can see the credit panel in the **Self-managed tiers** view of the Analytics page. For anyone who can see that panel, the **Download** menu offers two extra CSV files with their own date ranges. **Credit burndown** lists the account's daily spend for the last 30 days, or 90 days when the **90 days** window is selected. **Credit top-ups** lists the credits added to the account. For the longest daily history, Noor selects **90 days** before downloading Credit burndown, because any shorter window, even **24 hours**, produces 30 days.